**Q: I subscribed in the Claude app on my iPhone. Anthropic makes Claude, so their support team handles my refund, right?**

Not in this case. Paying for a plan on Claude for iOS means that the subscription was bought through the Apple App Store, and Apple processed the payment. Apple is therefore the only party that can review the request and issue a refund. The Claude Support team has no access to App Store charges and can't refund them. Submit your request at reportaproblem.apple.com, signed in with the Apple Account that made the purchase. Whether the refund is granted is at Apple's discretion.